TARA, an AI road appraisal tool built with Claude Code by a transport engineer in Kampala, converts dashcam footage into a complete economic appraisal of a road. The description of the Code with Claude session about TARA says that this takes 5 minutes and costs $6. By comparison, the same description states that road appraisal otherwise takes weeks and costs tens of thousands of dollars.